A tooling engineer at a game studio maintains a TypeScript agent that teammates run on their own laptops. Each person keeps a shared add-on folder under their home directory, and the engineer has been hard-coding his own username into its location, which breaks for everyone else.

In the TypeScript Claude Agent SDK, that folder is a plugin, a local directory of skills, agents, hooks, or MCP servers. He can build its location with Node's `os` and `path` modules and load it beside the project's plugin:

```typescript
import * as os from "node:os";
import * as path from "node:path";
import { query } from "@anthropic-ai/claude-agent-sdk";

for await (const message of query({
  prompt: "Hello",
  options: {
    plugins: [
      { type: "local", path: "./local-plugin" },
      {
        type: "local",
        path: path.join(os.homedir(), ".claude", "custom-plugins", "shared-plugin")
      }
    ]
  }
})) {
  // Both plugins' features are available if they loaded
}
```

Writing `~` instead would not work, because the SDK leaves tilde paths unexpanded. If a teammate lacks that folder, the SDK skips the plugin and the session carries on.